The multi-tenant webhook handler in the Zoom plugin's Marketplace Publishing & ISV Guide is a `POST /webhook` route that receives Zoom events for every customer of a Marketplace app. Its first step is signature verification, and a failed check gets a 401 response with the text "Invalid signature". After that it reads `event` and `payload` from the request body and takes `payload.account_id` to determine which customer the event belongs to.

```javascript
if (!verifyWebhookSignature(req)) {
  return res.status(401).send('Invalid signature');
}

const { event, payload } = req.body;
const accountId = payload.account_id;
```